**After years of reviewing models, my gut says the nastiest hidden bugs come from someone typing a number over a calculation. Does Anthropic's audit-xls skill see it the same way?**

It does. The audit-xls skill, in the earnings-reviewer plugin of the anthropics/financial-services repository, says that hardcoded overrides are "the #1 source of silent bugs" in spreadsheet models and tells Claude to search for them aggressively. Related checks run at every audit scope: pasted-over formulas, where a cell looks like a formula but holds a hardcoded value; hardcodes inside formulas, such as the `1.05` in `=A1*1.05`; and hidden rows or tabs, which could contain overrides or stale calculations.